# Annotated Python: counting advisor outcomes for a dashboard

This function tallies what happened to each consultation in a response from the Claude API advisor tool. The tool is in beta and is called with `client.beta.messages.create(...)` and `betas=["advisor-tool-2026-03-01"]`. The advisor is the model that the request's main model, the executor, consults for planning.

```python
from collections import Counter

def tally(response, counts: Counter):
    for block in response.content:
        if block.type != "advisor_tool_result":            # (1)
            continue
        payload = block.content
        if payload.type == "advisor_result":               # (2)
            counts["plaintext"] += 1
            counts["plaintext_chars"] += len(payload.text)
        elif payload.type == "advisor_redacted_result":    # (3)
            counts["encrypted"] += 1
        elif payload.type == "advisor_tool_result_error":  # (4)
            counts["error:" + payload.error_code] += 1
```

1. The block type only locates consultations. It is identical for every advisor model and every outcome, so the real decision is made on the type of `content`, a discriminated union with three members.
2. `advisor_result` carries `text` and `stop_reason`. This is the only branch in which `.text` holds advice.
3. `advisor_redacted_result` carries `encrypted_content` and `stop_reason`. It comes from Claude Opus 5.6, Opus 5.5, Opus 5, Fable 5.2, Mythos 5.2, Fable 5.1, Mythos 5.1, Fable 5, Mythos 5, Sonnet 5.6, Sonnet 5.5 and Haiku 5.5 advisors. The developer cannot read the payload and can only replay it, and an unconditional `.text` gets nothing here.
4. A failed consultation carries `error_code` alone. The dashboard needs seven error series: `prompt_too_long`, `max_uses_exceeded`, `overloaded`, `too_many_requests`, `execution_time_exceeded`, `unavailable` and `model_not_found`.

Tallying leaves the blocks untouched. In a multi-turn conversation, append the whole `response.content` to `messages` for the next turn.